**Q: I review a lot of work that teammates generate with Claude Code cloud sessions. Is there a way to get from a PR or a report back to the run that made it?**

Yes. Each Claude Code cloud session has a transcript URL on claude.ai, and a session can find its own ID in the `CLAUDE_CODE_REMOTE_SESSION_ID` environment variable. With that ID, Claude can put a traceable link in PR bodies, commit messages, Slack posts, or generated reports, so a reviewer can open the run that produced them.

The variable's value starts with `cse_`, while the transcript URL expects `session_`. This command swaps the prefix and prints the link:

```bash
echo "https://claude.ai/code/${CLAUDE_CODE_REMOTE_SESSION_ID/#cse_/session_}"
```